Moving a coding conversation out of the Claude Code command-line interface (CLI) and into the Claude desktop app takes one command, `/desktop`. The web and a phone are two other places to continue the work. Inside the desktop app, pull request status monitoring, local code change review, and previews of running servers are all at hand, because Claude Code runs there directly.